**Q: If my Claude project hits a usage limit overnight, do I need to come back and nudge each thread by hand?**

Not with the default settings. Projects (public beta on Pro, Max, Ultra, Team, and Enterprise plans) have a setting called **Continue threads automatically when usage limits reset**, and it is on by default. It controls whether work that stopped at a usage limit continues on its own once the limit resets.

The setting covers both the threads, which are the sessions Claude starts for individual tasks, and the project conversation itself. You'll find it in the General section of **Project settings**. Turn it off there if you don't want stopped work to continue automatically.